**Is there a memory handler you don't have to write?**

Yes, if you work in TypeScript or Python and local disk is where Claude's memory files should go. The Claude API memory tool normally needs code in your application to run each command Claude requests, and these two SDKs bundle a ready-made local-filesystem version of that code. It is called `BetaLocalFilesystemMemoryTool` and is one of the SDK helpers in the beta namespace. The C# and Java SDKs provide helpers for storage you implement yourself: `BetaAbstractMemoryTool` and `BetaMemoryToolHandler` respectively.